Windows administrators who had left Claude Code's `managed-settings.json` in `C:\ProgramData\ClaudeCode` depended on a fallback in Claude Desktop, and v4.16336.0 (2026-11-03) took that fallback away. Claude Code itself reads just one folder, so after this release the old location is read by neither. Keep the managed settings file in `C:\Program Files\ClaudeCode`.